"Skip the confirmation at the end and test more ideas," suggests the owner of a ferry-timetable assistant built on the Claude API, looking at a thin testing budget.

A measured latency search cuts the other way: the plan shrinks before the money held back for the final re-run does. That reserve covers one fresh full pass, meaning a run over the whole eval less any tasks set aside, plus two rounds of removing each kept change once.

If what remains can't hold the whole plan, the developer spends first on the single-request, log and count routes, with caching at the front. Next comes the quick first pass over the model configurations, each one a combination of model, effort and thinking. Spending follows the priority order and stops where the money runs out.